Eight tools give an AI its way into All Too Human's free database of more than 380 New Zealand community grant funders: `search_funders`, `get_funder`, `list_filters`, `rounds_opening_soon`, `rounds_closing_soon`, `report_outcome`, `suggest_funder` and `flag_funder_detail`. That set is the tool list of Community Funding NZ, a plugin found in the Claude marketplace.